Retroactive classification of a worker typically goes to the general counsel (GC) together with outside employment counsel, following whatever the team's configured escalation table specifies. The reasoning offered is that dollar and enforcement exposure make outside-counsel review likely, and that reviewing an existing engagement calls for privilege, attorney leadership and a remediation plan. This recommendation appears in the out-of-scope message of worker-classification, a prospective-only skill in the employment-legal plugin of Anthropic's claude-for-legal repository.